"Parse the last JSON value" is the extraction method for JSON requested from Claude Sonnet 5.5 in the prompt rather than through structured outputs. Use `text` blocks only, and fail any response whose `stop_reason` is `"max_tokens"`. Attempt a parse at every `{` or `[`. After a success, resume from that value's end so nested values aren't counted separately, and retain the final value found. Verify the expected fields, retrying once if they're missing. Testing found nearly every response usable this way, with accuracy unchanged.